**Troubleshooting: a new tool doesn't run in the "Claude with Amazon Bedrock" notebook**

This entry covers the Python reminder project in the Claude Academy course "Claude with Amazon Bedrock", where Claude is offered functions, called tools, that the notebook runs at its request.

**Symptom: an exception beginning "Unknown tool name:".** The message comes from `run_tool(tool_name, tool_input)`, the routing function. It checks the name against if/elif branches and ends with this fallback:

```python
    else:
        raise Exception(f"Unknown tool name: {tool_name}")
```

The name in the message matched none of the branches. Add one that unpacks the input as keyword arguments, as the reminder tool's branch does:

```python
    elif tool_name == "set_reminder":
        return set_reminder(**tool_input)
```

The same notebook cell holds a similarly named function, so check that you are editing the right one. `run_tools`, defined after `run_tool`, collects the `toolUse` parts. The branches for tool names belong in `run_tool`.

**Symptom: the new tool is never requested.** Look at the tools array that `run_conversation` passes to `chat`. Tools are offered to Claude through their schemas in that one array, which for the complete project reads:

```python
tools=[
    get_current_datetime_schema,
    add_duration_to_datetime_schema,
    set_reminder_schema
]
```

If a schema is missing from the list, add it.

**Symptom: a multi-step request ends after one call.** Compare your loop with the course's version of `run_conversation`. That function goes on looping while the stop reason is "tool_use" and finishes only when the stop reason is a different value.